With a prepared cluster and a saved `cma-values.yaml`, two steps remain before Claude Managed Agents (beta) sessions get their own Kubernetes pods: install, then run the preflight check. The check is described in the install guide (`sandboxes/kubernetes/README.md` in `anthropics/anthropic-cli` on GitHub), which is also where per-cluster setup, upgrades, key rotation, and removal are explained. The install step pulls the `cma-sandboxes` chart from Anthropic's registry:

```bash
helm install cma oci://us-docker.pkg.dev/anthropic-public-registry/sandboxes/charts/cma-sandboxes --version 0.1.2 --namespace cma -f cma-values.yaml --wait
```